Console Admin API keys, personal keys and service account keys share one limit with the IP allowlist Admin API (beta) in a Claude Console organization: they are credentials for reading the list. Replacing the list is done with an access token. An access token with the `org:admin` scope also reads the list, so a job that fetches the ranges and then writes an updated set can use the token for both calls.